**Writing error handling for our Claude client. Can I skip the rate limit branch for traffic that lands on Priority Tier?**

Keep that branch. A Claude API request assigned to Priority Tier pulls from two places at once: your Priority Tier capacity and your regular rate limits. If servicing it would exceed the rate limits, the request is declined, regardless of its Priority Tier assignment.

What Priority Tier provides is prioritization over all other requests, which helps minimize "server overloaded" errors. It does not exempt a request from rate limits. This applies to organizations with an existing Priority Tier commitment. The tier is legacy, along with service tiers generally, and new commitments can't be bought.